`claude-fable-5-2` is the Claude API model ID for Claude Fable 5.2. It is the ID to use when someone asks for "fable" without a version number or names "fable 5.2" explicitly. Two descriptive requests also resolve to it: "most capable model" and "most powerful". All four phrasings lead to the same string.